**Which handlers need both branches**

Only six handlers in an executor (the application code that runs Claude's browser actions) have to cope with both pixel positions and element references. For the Claude API's browser use tool, `browser_toolset_20260801`, these are `hover` plus the clicks: `left_click`, `right_click`, `middle_click`, `double_click` and `triple_click`. Three members are limited to references: `scroll_to`, `form_input` and `file_upload`. Five are limited to coordinates: `scroll`, `mouse_move`, `left_mouse_down`, `left_mouse_up` and `left_click_drag`, the last taking one coordinate in `from` and another in `target`.